**My repo has a `.claude/skills` folder. Does a Claude Managed Agent pick those skills up, and will it notice one I push halfway through a session?**

It picks them up, but only as they stood at session start. Mounting a repository as a `github_repository` session resource in Claude Managed Agents also loads any skills stored in the `.claude/skills` directory at the repository's root. Discovery happens once per session, and it uses the repository state checked out when the session started. A skill you push mid-session is therefore missed by the running session; start a new session that checks out the updated state to load it. This loading of skills from a mounted repository works in cloud sandboxes only.